**Once I approve the plan, how does design-space-explore build each variant?**

The design-space-explore skill in Claude for Manufacturing applies each confirmed parameter set to the existing Autodesk Fusion model, and after each one it verifies that the model regenerated without error. The sequence has four parts: open, save-as-new, apply, and an untouched-check. It is written out in `reference/adapt-prior-model.md`. This mechanism is shared within the plugin, since the `rfq-to-quote` skill uses the same one to adapt a prior part's model. The base model is never modified in place during the process.